A RAG (Retrieval-Augmented Generation) application often has to show users which document an answer came from. With the Claude API, retrieved passages can be wrapped so that Claude's citations point back to the developer's own titles and source identifiers, in the manner of web search citations. The wrapper that provides this attribution is the search result content block, identified by `"type": "search_result"`.